To drop a group's own installation setting on an organization-owned plugin from Python, a Claude Enterprise administrator supplies two values. The target comes first, without a keyword, even though the plugin ID precedes it in the endpoint's URL path. The plugin ID follows as `plugin_id=`. With an Enterprise Admin API key that holds `write:plugins`, the Python SDK sends this Plugins API request through the `remove` method of `client.organization.plugins.installation_settings`:

```python
client = anthropic.Anthropic()

client.organization.plugins.installation_settings.remove(
    "rbac_group_01F3xQqQzXyWvUtSrQpOnMlK",
    plugin_id="plugin_01Hq3vX8kZcN2mB7pR4tY9wL",
)
```